**Q: So TELUS lets its people pick from several AI models. Which one did they end up favoring, and how much traffic does the platform see?**

Claude was the favorite, according to Justin Watts, Distinguished Engineer at TELUS. The choice is offered through Fuel iX, TELUS's proprietary generative AI platform. Watts said in Anthropic's customer story: "When TELUS gave our team access to multiple AI models through Fuel iX, Claude became the overwhelming choice."

On volume, he said the platform processed 100 billion tokens monthly, tokens being the units of text that language models read and write. That figure describes Fuel iX as a platform, which hosts multiple models. Watts added that Claude was the preferred model for "some of our most complex and creative tasks."